A market-analysis agent has a guard that aborts any turn containing a tool call unless the turn ended specifically to run that tool. The guard also kills turns that were only paused and could have continued.

Those turns report `stop_reason` `pause_turn`. From `@anthropic-ai/sdk` 0.121.0, the beta tool runner in the Claude TypeScript SDK (`client.beta.messages.toolRunner`, the helper that executes tool calls) resumes them by itself. The guard should therefore let `pause_turn` through along with `tool_use`. In the outer loop of a runner created with `stream: true`:

```typescript
class TruncatedToolInput extends Error {}

const message = await messageStream.finalMessage();
const hasToolUse = message.content.some((b) => b.type === "tool_use");
if (hasToolUse && message.stop_reason !== "tool_use" && message.stop_reason !== "pause_turn") {
  throw new TruncatedToolInput(`tool input cut off by ${message.stop_reason}`);
}
```

On 0.121.0 or later the agent needs no resume code of its own, and a tool call cut off by `max_tokens` is still blocked.